**Q: If `openshell-prover` passes on my Claude Managed Agents sandbox, that shows the agent behaved itself, yes?**

No. The prover compares two policies and says nothing about what an agent did. The NVIDIA OpenShell quickstart uses it to detect drift between a sandbox's live policy and `policy.yaml`. It fills in the `SESSION_ID` and `ENVIRONMENT_ID` placeholders, exports the live policy and compares the two:

```sh
sed -e "s/SESSION_ID/$session/" -e "s/ENVIRONMENT_ID/$environment/" policy.yaml > boundary.yaml
openshell sandbox get "$sandbox" --policy-only > sandbox.yaml
openshell-prover check sandbox.yaml --boundary boundary.yaml
```

`result: within_boundary` with exit 0 means the sandbox allows nothing the file does not. `result: exceeds_boundary` names a counterexample, such as `example.com:443` after a rule for that host was added, and exits 1. Treat any non-zero exit code as drift.